Jaclyn Rice Nelson, co-founder and CEO of Tribe AI, said she started the company to fill a gap between the AI technology coming out of companies like Anthropic and enterprises' ability to get value from it. In Anthropic's case study she shared the question she puts to customers: "if you were to rebuild your company today with all of the capabilities of AI, would you operate the way you operate today?" By her account, the answer is always no.